Traffic to a bakery chain's prompt-review server dropped to zero on Tuesday and never recovered. The developer learns that an Owner switched the whole capability off in claude.ai that day and back on minutes later.

That explains it. Inference hooks, the Claude Enterprise feature that asks an AI security server for allow or deny verdicts, are unlocked by **Allow for your organization**. The switch is in the **Inference hooks** section of **Data and privacy**, under **Organization settings**. Each time it is turned on, it forces **Enforce verdicts** off, even for a configuration that was enforcing before. While **Enforce verdicts** is off, the server is never contacted and nothing is inspected.

An Owner or Primary owner should open the Inference hooks settings page, whose breadcrumb reads **Data and privacy / Inference hooks**, and turn **Enforce verdicts** back on.